**I clicked through the Console to federate our first Google Cloud service. Now I want to script the next one. Does the Admin API expect different issuer or rule values than the UI?**

The values carry over unchanged. For Workload Identity Federation (WIF) between Google Cloud and the Claude API, the issuer and federation rule values are the same whether you enter them in the Claude Console wizard or send them to the Admin API.

For teammates who prefer the UI, the route is the Workload identity page at `platform.claude.com/keys/workload-identity`, then **Connect workload**, then the **Google Cloud** tile. The wizard takes you through three things: registering the issuer, creating a service account and creating a federation rule. It creates those resources for you. Your script can reuse the one Google issuer, because workloads are differentiated with rules.